`claude-haiku-5-5` is the model ID to use when migrating Messages API code from Claude Haiku 3.5 or Claude Haiku 3 to Claude Haiku 5.5. It replaces `claude-3-5-haiku-20241022`, the alias `claude-3-5-haiku-latest`, and `claude-3-haiku-20240307`. On Claude Models on Google Cloud (Google managed), it replaces `claude-3-5-haiku@20241022`. A Messages API request body with the new ID looks like this in JSON:

```json
{
  "model": "claude-haiku-5-5",
  "max_tokens": 16000,
  "messages": [{ "role": "user", "content": "..." }]
}
```